A developer at an online furniture shop is reading the policies for the bucket behind its Claude shopping assistant. Paths such as `safeguards-data/slab/` appear alongside `slab/`, and he takes them for leftovers worth trimming.

Those paths are intended. Customer-owned storage in Enterprise Frontier Safeguards (beta) keeps Sealed Safety Data in your own Amazon S3 bucket and gives Anthropic access through seven IAM roles. For five of them, `ingest`, `read`, `maintenance`, `media-erasure`, and `verify`, the permissions extend to the same prefixes nested under `safeguards-data/`. The `ingest` role's access to `slab/`, for example, applies to `safeguards-data/slab/` as well.

The bucket's lifecycle rules and bucket policy also cover those nested prefixes. He should keep the paths, and anyone copying the settings from the CloudFormation template into their own tooling should copy them along with the rest.